**Choosing a skill in the GitBook plugin for Claude**

The GitBook plugin in the Claude Marketplace divides documentation work among several skills. For building and writing tasks, the kind of job points to the skill.

*A whole documentation site has to be created or maintained.* This is the job of configure-site, which handles GitBook sites end-to-end. Its work includes designing the structure from source content, scaffolding a Git monorepo, setting up a GitHub or GitLab remote, and driving the GitBook API by REST or MCP.

*A GitBook markdown page needs creating or editing.* Use write-docs. It writes, authors, edits and formats GitBook documentation pages, whether they are handled in a Git-synced repo, an IDE or any text editor.

*The task involves a GitBook OpenAPI block or `{% openapi %}` block.* That calls for write-openapi, which authors, configures, structures and troubleshoots OpenAPI/Swagger API reference documentation in GitBook.

*The product's code has changed.* The document-code-change skill documents such a change automatically. A ticket, a pull request, a thread, pasted context or an existing docs draft can each serve as the thing it is pointed at.

*GitBook itself needs extending.* Choose build-integration, the skill for building, developing and publishing GitBook integrations. These are apps running inside GitBook that extend the editor, add custom blocks, react to events and connect external services via OAuth.